**I heard Chatbase doubled its users after adding Claude. Is that the right number?**

The reported figure is higher. According to Anthropic's Claude Platform case study on Chatbase, the AI customer support platform tripled its user adoption after integrating Claude. The case study lists this as one of its headline results, worded as tripled user adoption "since integration," and repeats it among the things Chatbase achieved with Claude. It gives the result as a multiple only, with no absolute user counts and no time span for the growth, so the accurate statement is that adoption grew threefold since Claude was integrated, as Anthropic's case study reports it.